**When the HTTP layer already sends trace headers**

An inventory service for a grocery chain instruments its HTTP client, which adds trace headers to every outgoing call. After adding the Anthropic Python SDK, the developer wants only that layer to be responsible for those headers, while keeping the SDK's OpenTelemetry spans.

By default the SDK sends trace context, in headers such as `traceparent`, and baggage (key-value pairs in the W3C `baggage` header) when the application's propagator writes it. The `propagation` option turns this off:

```python
from anthropic import Anthropic

client = Anthropic(open_telemetry={"propagation": False})
```

This client stops sending trace context and baggage headers, and it continues to emit spans. The environment variable `ANTHROPIC_OPEN_TELEMETRY_PROPAGATION=false` is the alternative to the code setting. Every SDK except C# offers the option. Passing `open_telemetry` in code overrides the related environment variables as a whole, so any nested key left out takes its default.